**Ending Claude's follow-up on a pull request on purpose**

To make Claude quit its ongoing work on a pull request, which Claude Code calls a watch, type `/steward stop` or `/ship stop`. The recorded reason is `you asked`. You may instead see `No pull request is being watched in this session`, or `Nothing to stop. This session isn't watching a pull request`. Either message means that no watch was active when you typed the command. Look earlier in the session for a line beginning `Stopped watching`, which explains why a previous watch ended.